**Costs that outlive a stopped turn**

Two periods after an agent stops can still be counted in Claude Managed Agents (beta): the time during which its leftover scripts keep working, and possibly the time during which the server holds those scripts paused. The stop may come from a refusal or from an error. The cost involved is session runtime, and the situation arises in sessions with async tools, where the agent makes tool calls from short scripts that can stay open after it stops.